**Pulling scattered background into a one-page brief**

Background for an important meeting is often spread across email threads, documents in SharePoint and files in OneDrive. A short brief that lists expected decisions, advance questions, the key numbers and the topics still needing input brings it together. After a weekly plan shows which meetings need prep, the user can ask Claude for that brief, and Claude searches those sources through its Microsoft 365 connector to assemble the meeting prep materials.